A freelancer is quoting a fixed price to add customer-paid Claude usage to a client's fitness-program builder. The client wants it built once and left untouched for years, so the freelancer checks how settled the underlying service is.

Claude Platform OAuth is a Beta Service, meaning prerelease software. Its endpoints, parameters and behavior can change during the beta, and it might not be suitable for production use. It is provided under the developer's agreement with Anthropic, such as the Commercial Terms of Service, and under the Service Specific Terms.

She states the beta status in the quote and adds a line for follow-up maintenance. In the code, she keeps URLs such as `https://auth.claude.com/v1/oauth/token` and the parameter names in one module so that a change touches one place.